# Side effects of a mismatched strict tool call

Strict tool use is the Claude API feature, enabled with `strict: true` on a tool definition, that holds Claude's tool inputs to a JSON Schema. A mismatched call is one whose input doesn't fit the schema, or one that names a client tool absent from the request. The most direct consequence, on models later than Claude 5.5, is silent: the response can come back with a shorter list of tool calls than the application anticipated, without any error. The effects can also reach other parts of the same request.

**Thinking.** Some thinking might never appear in the response and yet be charged against the output token limit. Further thinking blocks might not appear in that response at all.

**Compaction and clearing.** Compaction at a token threshold might not run again for the remainder of the request. The same holds for tool result clearing. Either one might wait until the application sends its next request.

**Inference hooks.** Where Inference hooks govern the request, the response can halt with the stop reason `schema_enforcement_failed` rather than go on to run server tools or MCP tools. A response with that stop reason is meant to be thrown away with its calls unexecuted.

**Strict server tools.** When a server tool is strict, a matching call is the condition for running it, so a call that fails the schema doesn't trigger the tool. Code execution is the one exception to this rule.

These effects are possibilities rather than certainties, apart from the server tool rule. An application can't assume that a mismatch shows up in all of these places, or that the effects stay confined to the call itself.